**Q: We resume old Claude Code sessions from scripts with `claude -p`. Will mods that Claude wrote earlier in those sessions come back, and can I prevent it?**

They can come back. When you resume a Claude Code session, either interactively or with `claude -p`, the mods already in that session's mods folder can load without asking you.

To keep a particular mod from loading on resume, delete its directory. You'll find it in the session's mods folder, `~/.claude/dev-mods/` followed by the session's ID, where Claude gives each mod a directory of its own. Answering **Not now** earlier does not prevent this, since those mods load without asking the next time the session starts.